Room Apps is the smallest of the 10 tags in the Zoom Rooms API, as inventoried in `rooms.md` in the partner-built Zoom plugin (anthropics/knowledge-work-plugins). It holds exactly one operation, summarized as "Config Zoom Room Controller Apps", which configures apps for the Zoom Room Controller. The operation ID is `ConfigZoomRoomControllerApps`, and the method and path are:

```
POST /rooms/controller/apps/config
```